**`MessageParamRole` and `BetaMessageParamRole` in the Claude API C# SDK v13**

`MessageParamRole` is what the `Role` property of a `MessageParam` holds in v13 of the C# `Anthropic` package, and `BetaMessageParamRole` plays the same part for `BetaMessageParam`. They take over from the `Role` enums, which v13 removed from both `Anthropic.Models.Messages` and `Anthropic.Models.Beta.Messages`. A check for an assistant turn keeps its `.Value()` call and compares against the new type:

```csharp
if (message.Role.Value() == MessageParamRole.Assistant) { }
```